**Can I force our org's plugin to update on claude.ai right now, without pushing another commit?**

Yes, with **Re-sync**. In claude.ai organization settings on a Team or Enterprise plan, that action syncs a plugin marketplace (the Git repository that lists your organization's plugins) immediately. Members then get whatever version is on the repository's default branch, with no new push required. An Owner is the one who selects it, so ask one if that isn't your role. It's useful when the update is already on the default branch but **Sync automatically** was off, since no scheduled sync will pick it up later. Some menus show **Check for updates** in place of **Re-sync**.